"How do I attend two meeting rooms at the same time?" is a common forum question, according to the Zoom plugin for Claude, which helps plan, build and debug Zoom integrations. The plugin is partner-built and sits in the anthropics/knowledge-work-plugins repository on GitHub. It answers the question inside its meeting-sdk skill, on a reference page called "Multiple Meetings and Multiple Instances".